# Decision Guide: Interpreting the Outcome of a Spend Limit Increase Request

This guide is for developers interpreting spend limit increase requests, meaning requests to raise a spend limit, in the Claude API's beta organization endpoints. Each question points to the type that answers it.

**Has the request been settled, and which way?** Use `BetaSpendLimitIncreaseRequestStatus`. Its value is `"approved"`, `"denied"` or `"pending"`, and no other value is listed.

**By what route was it resolved?** Use `BetaSpendLimitIncreaseRequestResolution`, which describes how the request was resolved. The type is either a `BetaSpendLimitIncreaseRequestDecisionResolution` or a `BetaSpendLimitIncreaseRequestAutoApprovalResolution`. Read the resolution as follows:

- If it is `auto_approval`, the request was approved automatically under the organization's auto-approval setting.
- If it is `decision`, the request was resolved in some other way. That covers an approve or deny call to the API, an admin's action in claude.ai, or an action by Anthropic.

Because `decision` covers three routes and includes both approvals and denials, that value alone does not show which route was taken or which way the outcome went. The status supplies the direction.

**Who approved or denied it?** Use `BetaSpendLimitIncreaseRequestResolvedBy`. This type identifies the party behind the approval or denial and comes in two forms:

```
BetaSpendLimitIncreaseRequestResolvedBy = BetaSpendLimitUserActor or BetaSpendLimitScopedAPIKeyActor
```

Status, resolution and resolved-by thus answer three separate questions about a request: what the outcome is, how it came about and who was responsible for it.